**Why chat and Cowork may still appear separately**

Members of a Team or Enterprise organization may find chat and Claude Cowork offered as two separate options even though a new Claude experience merges them. Pro, Max, and Ultra plans are receiving that merged experience through a rollout. For Team and Enterprise plans, availability depends on the organization: the separation stays in place until it turns on **Chat and Cowork unified**.